**My MCP server is a container image. Does it have to live on Docker Hub to be listed in the MCP Registry?**

Docker Hub is one of six options. For Docker/OCI images, the MCP Registry currently supports:

- Docker Hub (`docker.io`)
- GitHub Container Registry (`ghcr.io`)
- Quay.io (`quay.io`)
- Google Artifact Registry (any `*.pkg.dev` domain)
- Azure Container Registry (`*.azurecr.io`)
- Microsoft Container Registry (`mcr.microsoft.com`)

Whichever host you pick, the image is declared with `"registryType": "oci"` in `server.json`, the file that describes your server. The MCP Registry is in preview, and breaking changes or data resets may occur before general availability.